**Our staff can upload their own skills in Claude Desktop. Does anything check those for malicious content before they're used?**

Yes, if an administrator turns it on. Claude Desktop on third-party (3P) has a feature called skill scanning, which examines the skills that users create or upload in the app. A scan looks for signs that a skill is malicious, such as hidden code execution, credential exposure, or data exfiltration. In Claude Desktop 20.10192.0 or later, the feature also checks the plugins that users upload. Skill scanning is off by default, so these scans don't run until an administrator enables it.